Code that ran with a single-workspace Developer API key can start failing after someone swaps in a key scoped to the organization. If its Claude API requests never sent `anthropic-workspace-id`, they now lack a required header. Two fixes exist: send the header with the target workspace's ID, or use a key that is scoped to a workspace. Until one is applied, the API answers with a 400 `invalid_request_error` stating that the key is not scoped to a workspace.